**`_meta.ui.resourceUri` at tool-call time**

`_meta.ui.resourceUri` is a field on an MCP tool that tells the host which resource renders that tool's UI. When a host that supports MCP Apps (interactive UI from an MCP server, shown inside a Claude conversation) calls the tool, three things follow. The host reads the field, fetches the resource it names, and renders the resource's HTML in a sandboxed frame. A tool declares it like this:

```js
_meta: { ui: { resourceUri: 'ui://quickstart/dice' } },
```